**Asking one question of every analyzed session**

An organization on a Claude Enterprise plan can add a question that Claude answers session by session, for each session a smart report analyzes. The report, which examines a team's use of Claude, then shows what share of sessions and of spend falls under each answer. To see which sessions make up an answer, select its bar. These results appear in the report under the name Custom insights.